**Is a thread limit in a project enforced?**

Telling Claude "Run at most two threads at a time" in a Claude Code project conversation doesn't create a hard cap. Claude treats a preference like this as an instruction to keep to, not an enforced setting. Without being asked, it stores the preference in project memory and applies it in later cloud threads, the cloud sessions that handle individual tasks. When exact wording matters and every thread should have the rule from the outset, add it to project instructions. This describes Projects, in public beta on Pro, Max, Ultra, Team, and Enterprise plans.